A `tool_search_tool_result` block delivers the outcome of the Claude API tool search tool in a streamed response. The stream pauses while the search runs, and the block then arrives in a `content_block_start` event. Its `content` is a `tool_search_tool_search_result` holding a `tool_references` array that names the tools found. Claude then carries on with those discovered tools.

```sse
event: content_block_start
data: {"type": "content_block_start", "index": 2, "content_block": {"type": "tool_search_tool_result", "tool_use_id": "srvtoolu_xyz789", "content": {"type": "tool_search_tool_search_result", "tool_references": [{"type": "tool_reference", "tool_name": "get_weather"}]}}}
```